`get_bank_account_transactions` is the Xero connector tool that returns bank-feed lines. It is not the monthly register by itself, and the tool's own description says not to treat it as one. The month-end-prep skill in Anthropic's Small Business plugin splits the roles this way: bills and invoices carry the coded detail, while this bank queue carries what has been matched and what has not.